# Design note: Claude Code signals for a SIEM

**Division of work.** Claude Code supplies a raw stream of OpenTelemetry events and stops there. Our Security Information and Event Management (SIEM) platform or observability backend has to provide the anomaly detection, baselines, cross-session correlation, and alerts.

**Sign-in, server, and plugin signals.**

- `auth` covers the `/login` and `/logout` commands. Rules read `action`, `success`, and `error_category`.
- `mcp_server_connection` covers a Model Context Protocol (MCP) server connecting or failing. Rules read `status`, `server_name`, `is_plugin`, and `error_code`. The `server_name` attribute needs `OTEL_LOG_TOOL_DETAILS=1`.
- `plugin_installed` covers a plugin install and where the plugin came from. Rules read `plugin.name`, `marketplace.name`, and `marketplace.is_official`.

**Policy state per machine.** `managed_settings_resolved` answers three questions: which managed settings sources the machine runs on, whether its policy helper is healthy, and why it refused to start. The attributes are `managed_settings.trigger`, `managed_settings.sources`, `managed_settings.source_behavior`, `managed_settings.helper.state`, and `error.type`. Two more, `managed_settings.settings` and `managed_settings.resolved_sha256`, arrive only with this variable:

```bash
export OTEL_LOG_MANAGED_SETTINGS=1
```

**Claude Desktop.** Actions of the Simulator tool in Claude Desktop have an event of their own, `host.mobile_simulator.action`. It carries `sdk_host.action`, `sdk_host.device_id`, `sdk_host.url`, and `sdk_host.success`.

**Follow-up.** A rule that counts unsuccessful `auth` events over time, or one that compares plugin installs between sessions, gets written in the SIEM, since Claude Code does neither calculation.